**Does the latency workflow pick the fastest result for me?**

*Once `/claude-api latency-optimize` has timed a few candidates for my Claude API app, I expect it to apply the winner automatically. Right?*

No, that choice is yours. At the end, with the measured numbers in hand, the Claude Code workflow asks which result to apply, and if you don't answer, nothing is applied. This is separate from permission to edit: a request like "make it faster" lets it edit your working tree, uncommitted and one change at a time or each as its own patch, but an edit counts as a proposal until it has been measured. Committing needs its own yes. If you were away during the work, your application's files are left as they were and each change comes back as a patch file.